The `performance-report` skill belongs to the Marketing plugin in Anthropic's knowledge-work-plugins repository on GitHub. It builds a marketing performance report that contains key metrics, trend analysis, wins and misses, and optimization recommendations ranked by priority. Its description names three occasions for using it: wrapping up a campaign, preparing weekly, monthly or quarterly channel summaries for stakeholders, and translating data into an executive summary that sets out priorities for the next period.